**Sign-out is not a ban: the Claude Enterprise `sign_out` request**

The Admin API's sign-out request (in beta) ends three things for a member of a Claude Enterprise organization: sign-in sessions, trusted devices, and OAuth tokens for that organization.

```
POST /v1/organizations/users/{user_id}/sign_out
```

The member is not removed and is not blocked afterward. Nothing in the request prevents a fresh sign-in, and the person can be back right away. Keeping someone out takes a further step, such as removing them from the organization.